More than 22 websites, plus their localized material, had to take on a new brand and stay compliant in every territory. etoro and its brand-implementation partner, Curious Endeavor, handled research and strategy with custom methods built on Claude, then carried out implementation through Claude Design, building pages and components in Figma. Launch took ten weeks against a comparison of 6+ months. The rebrand they delivered is etoro's "Know better."